**`sessionRetentionHold`**

`sessionRetentionHold` is a boolean managed configuration key that suspends session deletion in Claude Desktop. It was added in v1.52386.0, released on 2026-09-10. That spelling is the MDM key for plist or registry deployment. The JSON form, for a local file or bootstrap remote configuration, has a different name: `legalHold`, nested in the `sessionRetention` object that also holds the Chat, Cowork and Code retention periods.

```json
{
  "sessionRetention": {
    "legalHold": "<boolean>"
  }
}
```